**Beginner question: Claude Opus 5.6 gave me two text blocks for one structured outputs request. Do I join them together?**

No, take the last one. A structured outputs response from Claude Opus 5.6 can hold several `text` blocks, and an earlier block can contain unfinished JSON. The JSON output to read is in the last `text` block, and you should use it only when the stop reason is `end_turn`.

If you let the SDK do the parsing, add error handling around the call. In both the Python and TypeScript SDKs, `client.messages.parse()` can raise a JSON error, so catch parse errors there. It's also worth moving to the latest version of your SDK as part of the switch to Claude Opus 5.6.